The cim-builder skill, found in the Investment Banking plugin of Anthropic's anthropics/financial-services repository, sets the total length of a Confidential Information Memorandum (CIM) at 40-60 pages. Its reasoning balances two needs. The document should hold enough detail to inform first-round bids in a sell-side M&A process, and it should not run so long that buyers won't read it.